**The `input_schema` field and its two companions**

`input_schema` describes the arguments of a client-side tool (a tool that the application runs) in the Claude API. It has `"type": "object"`, a `properties` map in which every parameter gets a `type` such as `"string"` or `"integer"` plus a `description`, and a `required` list of parameter names. Beside it in the tool object are `name` and `description`. This Python example is shortened to one parameter:

```python
{
    "name": "get_quote",
    "description": "Calculate the insurance quote based on user input. Returned value is per month premium.",
    "input_schema": {
        "type": "object",
        "properties": {
            "make": {"type": "string", "description": "The make of the vehicle."},
        },
        "required": ["make"],
    },
}
```